Confirming that no Slack channel can reach a host such as `api.example.com` takes more than listing rules through the API. A channel's own Bundle is unreadable through the beta, Claude Enterprise-only Claude Tag API, so it has to be opened in claude.ai. The channel's environment needs review too, since some requests fall under it and not under domain entries. In each Bundle, the administrator also inspects the credentials and the allow entries, wildcards like `*.example.com` and `*` included. Together these checks reveal every exception to a Claude Tag block entry in an Anthropic-hosted environment.